**Compilation versus extraction in the Claude Cookbook content policy enforcement pipeline**

The Claude Cookbook content policy enforcement pipeline has two Claude stages that run at very different rates. Compilation, which turns written policy into JSON rules, happens once per policy change. Extraction, which pulls typed fields from a submission, is the single Claude call made per piece of content. At volume, then, the extraction prompt is the only one to optimize. In the guide's own Python helpers, the two stages look like this:

```python
# once per policy change
doc, attempts_ = compile_policies(dom["policies"], dom["schema"], dom["context"])
# once per piece of content
f = extract_fields(s["submission"], dom["schema"], doc.get("derived_fields", {}))
```